**Header checklist for billing a customer from our backend?**

*We authenticate as our operator service account, not with customer tokens. Claude API linked billing. Just the list, thanks.*

When `billing_policy` sets `bill_to: "user_profile"` and the request doesn't use the customer's access token, send both of these:

| Header | If you omit it |
| --- | --- |
| The `user-profiles-billing-2026-10-01` beta header | `400 invalid_request_error`, no error code |
| `anthropic-user-profile-id`, holding the customer's user profile ID | 400 `user_profile_required` |

A user profile is what the customer's Claude organization gets tied to when it links to your app, so the second header identifies the customer to bill. Requests authenticated with a customer's access token don't need it. Linked billing is in beta, so its parameters and behavior can change.